**Reloading state only when Claude Code actually reset it**

Compaction doesn't reset a Claude Code mod's `$.state`, so there is no reason to reload saved values then. Yet the event that follows `/clear`, `/resume`, and `/branch` is fired after compaction and at startup too. To react to the three resetting commands alone, list their source values: `clear`, `resume`, and `fork`, the last being what `/branch` reports. They go in the `source` filter of the `classic.SessionStart` hook. Below, `loadCount` is the mod's own JavaScript function that copies a `$.store` value into `$.state`:

```javascript
on('classic.SessionStart', { source: ['clear', 'resume', 'fork'] }, async ($, e, next) => {
  await loadCount($)
  return next(e)
})
```